Felix has a Free Claude account that he uses for recipes, and his employer, a logistics company, also added him to its Claude Team organization. While setting up Claude in his work Outlook, he selects "Connect" in the browser and gets a page that links to an upgrade. He reaches for his credit card.

Paying is unnecessary. Claude for Outlook is not available on the Free plan, which explains the page, but a person who also belongs to an organization on a Team or Enterprise plan does not need to upgrade. The fix is to connect with the organization instead of the Free account. On the same browser page, Felix does three things:

1. He selects "Try a different account".
2. He chooses his employer's organization.
3. He selects "Connect" again.